**What the checkpointing option sets internally**

Turning on `enableFileCheckpointing` in TypeScript, or `enable_file_checkpointing` in Python, makes the Claude Agent SDK set an environment variable on the application's behalf. The option has to be enabled on the session doing the rewind, since that is the only condition under which the SDK sets the variable. Running the Claude Code CLI directly, as in `claude -p` with `--rewind-files`, gets no such help, because the bare CLI never sets it. The variable is `CLAUDE_CODE_ENABLE_SDK_FILE_CHECKPOINTING`.